**What handles tool calls in `commerce_common`, and what's a "delegate"?**

Tool calls are handled by `BaseToolExecutor`, in the `execution.py` module of `commerce_common`, the shared package in Anthropic's anthropics/commerce-agents repository. `BaseToolExecutor` covers dispatch, the failure ladder, skills, presentation, delegates and memory. That module also has `split_status`, which deals with a call's `status` line and hands it to the host. As for delegates, the mechanism lives in a separate module, `delegation.py`, as `DelegateExtension`: an isolated model task that sits behind a tool.